**Q: Who's Joel Hron, and how does he decide whether an LLM is good enough?**

Joel Hron is the CTO of Thomson Reuters. According to Anthropic's article of July 8, 2026, he had joined four years earlier, when Thomson Reuters acquired his startup, and he works at the intersection of product, technology and strategy. His bar for choosing a large language model (LLM) to power the company's products is concrete. Hron and his team ask whether a new model's work can withstand the level of professional review that lawyers apply before they rely on something in their own work.